Someone who wants Claude to reach the US National Provider Identifier Registry, where the abbreviation NPI stands for National Provider Identifier, can look in the Claude marketplace for the entry titled "NPI Registry". That entry is the NPI Registry Connector, and giving Claude access to this registry of American healthcare providers is the job its listing assigns to it.